**Pre-launch checklist: the session creation call for an agent with MCP servers**

Before shipping a Claude Managed Agents integration (beta) whose agent declares Model Context Protocol (MCP) servers, check the call that starts the session. In the Python SDK it looks like this:

```python
session = client.beta.sessions.create(
    agent=agent.id,
    environment_id=environment.id,
    vault_ids=[vault.id],
)
```

**1. The credentials arrive here.** Authentication for MCP servers is supplied when the session is created, through `vault_ids`. A vault is a collection of credentials that you register one time and then cite by its ID. Teams on other SDKs should look for `vaultIds` in Java, `vaultIDs` in PHP, `VaultIds` in C# and `VaultIDs` in Go.

**2. The environment permits each host.** The `environment_id` matters for MCP because creation checks every declared server's host against that environment's networking. If networking is `limited` and the agent declares `https://api.githubcopilot.com/mcp/`, then the host `api.githubcopilot.com` must appear in `allowed_hosts`, or the call fails with a 400 error.

**3. Any bypass is deliberate.** Setting `allow_mcp_servers` to `true` in the environment's networking switches that host check off. Decide whether you want an explicit list of hosts or this setting.

**4. The connector is on.** Creation also fails when the organization has turned off the MCP connector, so the calling code needs a path for that failure.

**5. Success is not treated as a health check.** The call does not validate MCP connectivity or credentials. A returned `session` is compatible with an offline server or an expired token, so a launch test should go beyond creating the session.

Teams deploying on Amazon Bedrock should note that AgentCore Gateways replace server URLs on that platform.